# Prompt review: a request to Claude's Blackbaud connector

A new fundraiser asked a colleague to look over a message she planned to send to Claude, which her team has connected to Raiser's Edge NXT through the Blackbaud connector. Her draft read:

> QUERY gifts donor=John Doe. Write thank-you.

**Comment 1: the phrasing.** Query-style wording isn't needed. The connector takes requests phrased naturally, the way you would ask a colleague.

**Comment 2: the missing time period.** A gift history request should say which period it covers, and gift history analysis works well with timeframes of 1–3 years. A good model is "What are the details of John Doe's donations over the past year? Include amounts, dates, and campaigns."

**Comment 3: two requests in one message.** Keep this. Multiple requests can be combined when that is helpful, and here the gift details and the letter belong together.

**Comment 4: the letter.** Ask for a personalized note tied to a particular donation. Claude retrieves donor information and gift details to draft thank-you notes and outreach that reference specific gifts, which suits following up on donations and acknowledging major gifts.

The revised message:

> What are the details of John Doe's donations over the past year? Include amounts, dates, and campaigns. Then draft a personalized thank-you email to him for his most recent gift.

**Comment 5: after Claude replies.** Read the draft before it goes to the donor. AI-generated communications should be reviewed before sending, and this matters most when sensitive donor data is involved.